Before blocking out an afternoon to give the whole product team automatic access to Mixpanel from Claude, Kenji wants to know what he must line up. His company has no identity provider, so he plans to use Claude-issued auth, the beta option in Enterprise-managed auth (Team and Enterprise plans) in which Claude itself signs members in to a connector.

Four things need checking:

- The connector's provider must support Claude-issued auth. Mixpanel is in the beta.
- An admin of the connected service must be available to add a trusted issuer to the workspace. That admin might be Kenji himself.
- Users are matched by email, so each person's Claude email must match the email on their account in the connected service.
- Some providers have their own requirements, such as SSO on their side, and the provider's setup guide is the place to check.